Not every spawn request in a Claude Code self-hosted environment (public beta for Team and Enterprise plans) points to a problem. A session may have been paused, perhaps released by its runner under `--release-idle-session-min`, and then receive a message that calls for a runner once more. A request may also be pre-warming, sent before any session exists. Neither leaves anything to check. On an orchestrator with Claude Code v2.1.318 or later, the `spawn-runner` hook sees `CLAUDE_RUNNER_SPAWN_REASON` set to `resumed` in the first case and `prewarm` in the second.